A university's IT team writes a pre-check that greys out any add-on whose setting reads `not_available`. It ends up blocking ones that would work and missing some that fail.

The rule in the Claude Tag API (beta, Claude Enterprise organizations only) is narrower. Adding a plugin to a Bundle, the access set attached to Slack channels or workspaces, returns `400` with `plugin_not_available` for these settings:

* A group of members has its own installation setting for the plugin.
* An administrator set the plugin to `not_available`.
* The plugin has no organization-wide setting, and an administrator set its marketplace's default to `not_available`.

A plugin's setting can also show `not_available` simply because nobody chose one, and that doesn't block adding. The displayed value alone is therefore a poor test, and the pre-check also needs to account for group settings.